**Q: The 8D draft I got from the root-cause-capa skill has nothing written under D6 and D8. That's a bug, isn't it?**

It is deliberate. The root-cause-capa skill in the Claude for Manufacturing plugin tells Claude to leave D6 (Implement and verify) and D8 (Close and recognize) of the eight-discipline 8D report as structured placeholders with the fields laid out. They are never to be pre-filled, and never to hold plausible text that a reviewer might skim past and accept. Both disciplines require things that have not happened yet at drafting time: proof that the action worked, and a person signing their name.